A publishing tool lets editors upload whole manuscript series. Its upload check, written for an older Claude model, accepts anything up to 750,000 words on the assumption that this fits in 1M tokens. The team is now switching to Claude Sonnet 5.6.

That estimate needs updating. A tokenizer splits text into tokens, and the current Claude tokenizer was introduced with Claude Opus 4.7. On it, 1M tokens is roughly 555k words or 2.5M Unicode characters. Models before it fit about 750k words in 1M tokens.

A 700,000-word series would pass the old check but exceed the 1M-token context window on the current tokenizer. The developer should rebase the check on about 555k words or 2.5M Unicode characters. Both figures are approximations, so the threshold should leave some margin.